**Q: Subfolders in a plugin's scripts/ directory: needed or not?**

It depends on how many scripts the Claude Code plugin has. The plugin-structure skill in the plugin-dev plugin recommends a flat `scripts/` directory, with every file at one level, for a simple plugin with 5-10 scripts that are all related. Its flat example holds `build.sh`, `test.py`, `deploy.sh`, `validate.js` and `report.py`. At 10+ scripts, with clear categories or reusable utilities, it recommends categorized scripts grouped by purpose. The categorized example uses `build/`, `test/`, `deploy/` and `utils/` subdirectories, with files such as `build/compile.sh`, `test/run-unit.sh`, `deploy/staging.sh` and `utils/log.sh`.